# Help desk answers: changing the SSH client that Claude Desktop uses on Windows

These questions come from users who want Claude Desktop's SSH remote sessions to run through a different SSH client.

**I deleted my connection and added it again. Why is the host still on the built-in SSH client?**
Removing a connection and adding it back at the same address doesn't move the host to the OpenSSH client, and neither does editing the saved connection. The setting that moves it is `sshTransport`. On a device with a usable OpenSSH client, set it to `system-openssh`. Once a single connection succeeds that way, past use stops keeping any host on the built-in client, even if the setting is removed afterwards.

**I put the `ssh.exe` of Git for Windows first on my `PATH`. Will Claude Desktop connect with it?**
No. A position on the `PATH` never lets a client that isn't Microsoft's make the connection. The client has to be named in `sshClientPath`, which works with Claude Desktop 3.6556.1 or later. It is meant only for devices with one user, not for devices that several users share.

**Can I set `sshClientPath` and `sshTransport` myself, in my configuration file or under `HKCU`?**
Values in those places don't count for a non-Microsoft client. Both settings must come from machine policy (`HKLM\SOFTWARE\Policies\Claude`) or from the bootstrap server, a server that returns the app's configuration, that machine policy names.

**My sign-in points the device to an admin console organization that sets both values. Is that enough?**
It isn't. Values from an admin console organization that a user's own sign-in points the device to don't count either.